`single-loop/PLAN.md` is the plan file that decides where Anthropic's single-agent-loop skill (anthropics/single-agent-loop-kit) begins. When the repo has no such file, Claude starts at step 0, the audit. When the file already exists, Claude reads it and picks up at the first unticked box in its status list, and then at the first unticked item in its worklist.